**Q: I keep making typos in our Claude Desktop bootstrap template. Any way to get my editor to catch them?**

Point the template at the published schema. A bootstrap server returns each user's Claude Desktop configuration as JSON, and the keys it can set are described by JSON Schemas under `/third-party/claude-desktop/schemas/`: `bootstrap-config-v2.schema.json` for the nested format (recommended) and `bootstrap-config-v1.schema.json` for the flat one.

In a JSON response template, reference the schema with `"$schema"`. In YAML, add this comment with the schema's location in place of the ellipsis:

```yaml
# yaml-language-server: $schema=…
```

Either one gives you autocomplete and validation. Validation matters here because the app ignores keys it doesn't recognize, so a misspelled key name has no effect.